**Are QR codes stuck looking like blocky squares?**

*My brand is soft and hand-made, and a standard QR code would look harsh on my card. I figured there's no way around it.*

Claude can generate a custom-styled QR code that links to your website, for instance one with rounded corners in place of blocky squares. Ask for it in your design prompt with wording like "QR code to my website (make this with rounded corners instead of blocky squares—more organic and unique)." In Claude Academy's brand assets example, Claude placed the rounded code on the business card and also delivered it as a separate high-resolution PNG file.